A graduate student uses Claude Code for her simulation code. She has asked several quick questions with `/btw` and keeps pasting the answers into a scratch file so she can reread them. She has also installed many plugins over the semester and no longer remembers which ones she actually uses.

Claude Code 2.1.187 (June 23, 2026) brought an improvement for each habit. The `/btw` command gained ←/→ arrow navigation, so she can press the left and right arrow keys to step through earlier answers instead of copying them out. The `/plugin` command started surfacing plugins that haven't been used recently, so they can be cleaned up.

On 2.1.187 or later, she uses the arrows in `/btw` to revisit an answer and opens `/plugin` to see which plugins have been sitting unused.